**Q: We cap reasoning with a fixed thinking budget on older Claude models. What number should we pick for Claude Mythos 5?**

A: None, because manual extended thinking budgets did not work there. At their June 9, 2026 launch, Claude Mythos 5 and Claude Fable 5 had adaptive thinking as their only thinking mode, and a request that set a manual budget returned a 400 error.

Two other patterns were unsupported on both models, so check your request builder for them too:

- Assistant prefill, where you write the start of the assistant's reply yourself. It also returned a 400 error.
- Turning thinking off with `thinking: {"type": "disabled"}`.

Remove all three from requests aimed at `claude-mythos-5` or `claude-fable-5`.